The Operations plugin, Anthropic's business operations plugin for Cowork and Claude Code, is installed with two commands that are run in order. The first adds the GitHub repository anthropics/knowledge-work-plugins as a plugin marketplace, and the second installs the plugin named `operations` from that marketplace:

```bash
claude plugin marketplace add anthropics/knowledge-work-plugins
claude plugin install operations@knowledge-work-plugins
```